**Choosing an upload size for apartment listing photos**

A rental marketplace has Claude draft listing descriptions from landlords' photos, which are forwarded to the Claude API exactly as uploaded. The developer wants to shrink the files first and needs a sensible target size.

Pre-downscaling is the right move. Images and PDFs are billed as input tokens according to pixel area, about one token for every 28×28 patch, so resizing before the request lowers spend directly. The target is whatever resolution the task needs. A safe default is 1280×720, which caps an image near 1,200 tokens.

That figure rests on the current formula, so the developer should confirm it in Anthropic's Vision documentation before building a cost estimate on it. After adding the resize step to the upload pipeline, running the project's eval (its set of scored test cases) shows whether the descriptions hold their quality at the smaller size.